**Manifests and `resources/directory/read` in MCP skills**

A manifest, in the Model Context Protocol (MCP) Skills extension, lists `SKILL.md` and every supporting file of a skill with URI, SHA-256 digest, and byte size. For skills that have one, hosts MAY answer directory queries from that manifest. Directory reading through `resources/directory/read` also supports dynamic skills, whose entry uses `"resources": "dynamic"` for generated content, and other resource trees. Calling that method requires the server to declare `directoryRead: true`.